Mei, a backend developer, told Claude Code to give sandboxed commands a placeholder in place of her GitHub token. The placeholder appeared as planned, but `gh` stopped authenticating, because nothing put the real token back into the requests.

Her `sandbox.credentials.envVars` entry with `"mode": "mask"` was only half the setup. In Claude Code, `mask` substitution, the swap of the sentinel value for the real one, runs only through the sandbox proxy. It needs `sandbox.network.tlsTerminate` set. For plain-HTTP test networks the alternative is `sandbox.credentials.allowPlaintextInject`, which should stay off outside trusted test networks because the credential travels in cleartext.

Mei's requests use HTTPS, so she completes `~/.claude/settings.json` this way:

```json
{
  "sandbox": {
    "credentials": {
      "envVars": [
        { "name": "GITHUB_TOKEN", "mode": "mask", "injectHosts": ["api.github.com"] }
      ]
    },
    "network": {
      "tlsTerminate": {},
      "allowedDomains": ["api.github.com"]
    }
  }
}
```